NextAuth.js v4 takes `id_token_signed_response_alg` in the provider's `client` option, and giving it the value `ES256` makes the library accept the ES256-signed ID tokens that Anthropic issues through Sign in with Claude (beta). The same setting name and value work for `openid-client` v5, where they belong in the client's metadata instead. In both libraries the setting governs acceptance only and leaves Anthropic's signing algorithm untouched.